**Q: I've built plenty of worker pools. Walk me through the Claude subagent demo end to end: who calls what, in what order?**

The async subagents demo in the Claude Cookbook's async multi-agent orchestration recipe (Anthropic Python SDK with `asyncio`, model `claude-opus-4-8`) uses custom tools throughout. The lead agent spawns three helpers with `create_subagents`, which returns immediately.

Each helper calls `sleep` for N seconds, reports "done" to the lead with `send_message`, and then calls `wait_for_message`, which blocks until another agent messages it, to await further instructions.

Meanwhile the lead checks `get_status` while the helpers run. It collects their reports with `wait_for_message` and dismisses all three with `kill_subagents`, which cancels running helpers. No domain logic is involved, so the demo shows only the spawn, status, collect and kill path.